**How do I pull down the actual files for one version of a plugin through the API?**

Use the Download Plugin Version Archive endpoint of the organization Plugins API on the Claude platform. It takes the Plugin's ID and the version in the path:

```
GET /v1/organizations/plugins/{plugin_id}/versions/{version}/content
```

What comes back is that version's `.zip` archive, exactly as it was stored. Be aware that when the Plugin lives in a member's personal plugin marketplace, the download can be recorded on the Compliance API activity feed. The request covers a single version, the one named by `{version}`, and returns its archive without changes.